A wedding planner keeps a long to-do list full of nicknames, abbreviations and private project names, and she wants Claude to understand it the way a coworker would. She has just installed Anthropic's productivity plugin, from the anthropics/knowledge-work-plugins repository on GitHub:

```
claude plugin marketplace add anthropics/knowledge-work-plugins
claude plugin install productivity@knowledge-work-plugins
```

Her first step is the plugin's `start` skill, run as `/start`. It initializes the task system and the memory system, then opens the unified dashboard. The skill is meant for three occasions: setting up the plugin for the first time, bootstrapping working memory from an existing task list, and decoding the shorthand (nicknames, acronyms, project codenames) that a person uses in their todos. All three describe her case. The plugin is primarily designed for Cowork, Anthropic's agentic desktop application, and it also works in Claude Code.